**Q: The vendor's docs give a JSON config with `"type": "streamable-http"`, but Claude Code examples say `http`. Do I have to edit it before pasting?**

No edit is needed. When you configure a Model Context Protocol (MCP) server for Claude Code in JSON, whether in `.mcp.json`, in `~/.claude.json`, or through `claude mcp add-json`, the `type` field treats `streamable-http` as an alias for `http`. These two values mean the same thing:

```
"type": "http"
"type": "streamable-http"
```

The MCP specification calls this transport `streamable-http`, and accepting that name lets configurations copied from a server's documentation work unmodified. Don't remove the `type` field, though: an entry with a `url` and no `type` is a configuration error, and Claude Code skips that server.